**Is there JSON mode or similar in the Anthropic Rust crate?**

*Not sure of the proper term. I want output in a fixed shape, and I installed with plain `cargo add anthropic`.*

The feature is called structured outputs, and the method is `parse()`. It needs the `schemars` Cargo feature, so add that, for example:

```bash
cargo add anthropic schemars serde --features anthropic/schemars,serde/derive
```

Then describe the shape as a Rust type and pass it as the type parameter:

```rust
#[derive(serde::Deserialize, schemars::JsonSchema)]
struct Order {
    product: String,
    /// Unit price in dollars
    price: f64,
}

let reply = client.messages().parse::<Order>(params).await?;
```

With `params` built for a model such as `Model::ClaudeOpus5_6`, this call makes Claude reply with JSON that matches `Order` and deserializes it for you. The Anthropic Rust SDK is in beta; minor releases before 1.0 can include breaking changes.